**Where screen shares appear in a Zoom Custom UI app**

Screen shares get their own SDK child window in Custom UI mode of the Zoom Meeting SDK for Windows, apart from the video container. The partner-built Zoom plugin in the anthropics/knowledge-work-plugins repository has the app prepare this window ahead of time: it registers a listener with `pShareRender->SetEvent(&shareListener)` and calls `pShareRender->Hide()` so that it stays out of view until somebody starts sharing. This window is called the share render, and the manager `pMgr` creates it with `pMgr->CreateShareRender(&pShareRender, hParentWnd, rc)`.